**Q: Setup steps for extra scan categories in claude-code-security-review?**

There are two steps for the Claude Code Security Reviewer Action. First, create a text file that holds your custom security categories, for example `.github/custom-security-categories.txt`. Second, reference that file in the workflow step that runs the action, by setting `custom-security-scan-instructions` under `with:`:

```yaml
- uses: anthropics/claude-code-security-review@main
  with:
    custom-security-scan-instructions: .github/custom-security-categories.txt
```

The input takes the path to the file you created. Claude then checks the categories in that file in addition to the default categories when it performs the security audit.